**Question:** I only want short advice from Claude's advisor tool. Can I cap it at 500 tokens?

**Answer:** Not that low. The optional `max_tokens` field on the advisor tool (`advisor_20260301`, beta Messages API) has a minimum of 1024. It bounds the advisor's total output for each call, and that total counts thinking plus text, so thinking uses up part of the allowance.

```json
{
  "type": "advisor_20260301",
  "name": "advisor",
  "model": "<model ID>",
  "max_tokens": 1024
}
```

This field sits inside the advisor's tool definition and is distinct from the `max_tokens` body parameter at the top level of the request. The cap applies per advisor call. If you omit it, the advisor model's default output cap applies.